# Pairing session: scripting the digest and stack name together

Two engineers are wrapping the Enterprise Frontier Safeguards (EFS) storage deploy in a bash script. The CloudFormation stack builds their organization's own Amazon S3 bucket, so no user profile ID applies.

**Ines:** I called the stack `efs-storage`, and the deploy stopped with an `Fn::Select` error.

**Tomas:** That error means the stack isn't named `anthropic-storage-<RoleDigest value>`. It changed nothing. Compute the digest once and use it in both places:

```bash
ROLE_DIGEST=$(printf %s "anthropic-efs:${ORG_ID}/${BUCKET}" | sha256sum | cut -c1-20)

aws cloudformation deploy --stack-name "anthropic-storage-${ROLE_DIGEST}" \
  --region us-east-1 --template-file "$TEMPLATE" \
  --capabilities CAPABILITY_NAMED_IAM \
  --parameter-overrides OrganizationId="$ORG_ID" BucketName="$BUCKET" RoleDigest="$ROLE_DIGEST"
```

**Ines:** The full string is `anthropic-efs:<OrganizationId>:<UserProfileId>/<BucketName>`. You dropped the middle.

**Tomas:** With no user profile ID, you leave out that value and the colon before it, or just take the Claude Console's digest. When a `UserProfileId` is set, running `printf` is mandatory. On a Mac without `sha256sum`, use `shasum -a 256`.

**Ines:** How does this compare with the Console's command?

**Tomas:** It has the same shape, though the Console's version has our values filled in and may add options. `$TEMPLATE` is the Console's file, unmodified. If the Console shows a region other than `us-east-1`, we use that one, because a mismatch fails "Test setup".

**Ines:** What if we deploy with a mistyped digest?

**Tomas:** Anthropic can't find the roles. Before "Test setup" has passed, we delete the stack and its unused bucket and deploy again. Later on, changing `BucketName`, `OrganizationId` or `UserProfileId` cuts off Anthropic's access to that bucket. An existing stack under some other name can't take this file at all, so we would leave it as it is and contact Anthropic.